**Adding a cloud account without reapplying**

When an approved organization wants to use its verified Claude access from another cloud account, no fresh application is involved. Linking the new account to the same Anthropic organization is done in the Verification Portal, and the admin must also remember to switch on the organization's tier for that account. A second Claude organization is a different case, because every organization has to submit an application of its own. This is how approval works in the Cyber Verification Program (CVP).